# Troubleshooting: my MCP SDK reports a deprecation, but I target an older revision

**Symptom.** After upgrading a Tier 1 Model Context Protocol (MCP) SDK, you see an API marked deprecated, or a warning appears while your code runs. In Python it may be a `DeprecationWarning`, in Node.js a message from `process.emitWarning`, and elsewhere a line from a configurable logger. Your project targets a specification revision older than the one that deprecated the feature.

**Cause.** This is intended behavior under SEP-2596, the feature lifecycle policy created on 2026-04-17 (status Final). Tier 1, defined in SEP-1730, carries obligations that begin once the revision deprecating a feature is released as Current. The deprecation marker is attached to the SDK's API surface, whichever revision you target, so that consumers on earlier revisions get advance notice. Tier 1 SDKs also SHOULD warn at runtime when a deprecated feature is exercised. That warning exists for developers who never read API documentation, and it gives conformance tests something observable to check.

**What to do.**

1. Open the deprecated registry at `docs/specification/draft/deprecated.mdx`. This single page covers every feature currently Deprecated, so you do not have to search each revision's changelog.
2. Find the feature's row. It gives the deprecation SEP, the revision in which the feature became Deprecated, the migration path, and the earliest removal, which is the first revision from which the feature may be dropped.
3. Confirm details against the feature's own deprecation notice and the changelog entry. Those are the normative records; the registry is derived from them and has no normative force.
4. Plan the move. Existing implementations SHOULD migrate before the earliest removal date, and new implementations SHOULD NOT adopt the feature.